**Test setup and activation for a customer's EFS bucket**

**Test setup** is the Claude Console button to click once a customer confirms that they ran the bucket setup for Enterprise Frontier Safeguards (EFS) on Claude Platform. If you closed the dialog box, click **Finish setup** beside the bucket first. Until the test passes, the Console won't let you select the bucket for a workspace. With the Admin API, activate the bucket as you would your own. For Google Cloud Storage, wait 10 minutes before either action.